**Q: Since I always send the fallback credit beta, can my retry code assume that every refusal includes a token?**

It can't. Fallback credit is the beta Claude Messages API feature (`fallback-credit-2026-07-01`) that discounts a retry on another model through a token found at `stop_details.fallback_credit_token`, but certain refusals come without one.

Plan for that case in two ways. First, let your code omit the parameter when the token is missing. In the Python SDK, `fallback_credit_token=token or anthropic.omit` inside `client.beta.messages.create` does so, where `token` holds the value from the refusal. Second, consider the cost when server tools are involved: a retry that carries no token can execute those tools a second time and bill you for them again.